**One platform, two names in the logs**

An on-call engineer whose service calls Claude on Microsoft Foundry might see an unfamiliar product name in a 400 error and suspect that traffic went to the wrong place. The name is only an alias. Server-side fallback (the beta that retries refusals on another model) doesn't exist on Microsoft Foundry, and the error for setting its field calls the platform "Azure AI Foundry":

```text
The `fallbacks` parameter is not supported for Azure AI Foundry requests.
```